Starting Claude Code runners on demand as sessions queue takes a hooks directory holding a `spawn-runner` hook, passed through a mandatory `--hooks-dir` flag. The process that needs it is the autoscaling orchestrator, launched with the `self-hosted-runner orchestrator` subcommand. Its `--log-level`, `--health-port`, `--environment-secret-file`, and `--api-url` flags match the runner's in default values, and a shared flag uses the runner's environment variable whenever one exists. The orchestrator is an optional part of self-hosted environments, which Team and Enterprise plans can use in public beta.

```bash
claude self-hosted-runner orchestrator --hooks-dir ./hooks --log-level debug
```